On Monday morning, a developer reopens a half-finished project to collapse his company's booking subagents into one agent, and he cannot remember where Friday's session ended. The "Single loop plan" template (`skill/templates/PLAN.md`) in Anthropic's single-agent-loop-kit repository answers this with a Status section holding two checkboxes:

```
- [ ] Verdicts agreed with the person (end of step 0)
- [ ] Main eval agreed and baseline measured (end of step 1)
```

The rule for resuming is fixed. A new session picks up at the first unticked box in Status, and then at the first unticked item in the worklist, the plan's list of changes. If Friday ended with verdicts agreed but no baseline score, he resumes at the second box. With both boxes ticked, he goes to the first change not yet ticked off.